claude-md-improver, a skill in the CLAUDE.md Management plugin (anthropics/claude-plugins-official), tells Claude to show three things for each proposed change: which CLAUDE.md file to update, the specific addition as a diff or quoted block, and a brief explanation of why it helps future sessions. Its sample format begins like this:

```markdown
### Update: ./CLAUDE.md

**Why:** Build command was missing, causing confusion about how to run the project.
```

Once the user approves, Claude is to apply the changes with the Edit tool and preserve the existing content structure.